Every night, a hotel review-response tool queues thousands of replies, each charged to the hotel's own Claude organization. Its developer wants to drop hotels that have disconnected before the run starts and goes looking for an event to subscribe to.

No such event exists. With Linked billing, a beta feature of Claude Platform, a customer unlinks an app on the Linked platforms page in their Claude Console, and Anthropic doesn't tell the app. The developer receives no webhook event and no email; the unlinking email goes to the hotel's Admin and Billing members.

The app has to decide how often to check whether customers are still linked, and shortly before the nightly run suits this product. An unlink that happens between checks shows up as refused requests, with `user_profile_billing_not_authorized` or, for the ended connection's access token, possibly `401 authentication_error`.